`EnvironmentWorker.run()` starts the always-on loop for a Claude Managed Agents self-hosted environment, one where tools execute in a container you control, and it keeps looping until cancelled. The `EnvironmentWorker` class wraps the whole cycle of polling for work, dispatching it and executing tools, and it is the primary path for running a worker from the Anthropic SDK. From the command line, this command fills the same role:

```
ant beta:worker poll
```